# How Claude requests are routed on Amazon Bedrock (`bedrock-runtime`)

Amazon Bedrock's `bedrock-runtime` endpoint offers Claude through two endpoint types. A global endpoint routes each request dynamically to a region with available capacity. A regional endpoint, labeled CRIS, keeps routing within a specific geography. The developer selects between them with the prefix at the front of the model ID, and the other request parameters stay the same.

Compare two IDs for Claude Opus 4.6. `global.anthropic.claude-opus-4-6-v1` asks for global cross-region inference. `us.anthropic.claude-opus-4-6-v1` asks for the US regional endpoint.

Two conditions apply when `global.` is swapped for a regional prefix. First, the prefix has to be one that the chosen model takes. Second, the request has to go to an AWS region covered by that prefix: `us-west-2` works for `us.`, and `ap-southeast-2` works for `au.`, the Australian prefix.

The Python SDK shows both settings side by side. The region belongs to the `AnthropicBedrock` client, and the prefix belongs to the `model` argument:

```python
from anthropic import AnthropicBedrock

client = AnthropicBedrock(aws_region="us-west-2")

message = client.messages.create(
    model="us.anthropic.claude-opus-4-6-v1",
    max_tokens=256,
    messages=[{"role": "user", "content": "Hello, world"}],
)
```

Here `aws_region="us-west-2"` satisfies the second condition for the `us.` prefix. Editing the model string to begin with `global.` turns this call into a global one. Models numbered 4.6 or lower don't support API version `2026-10-21` on Bedrock, which the latest SDK sends by default, so this example needs the earlier major version installed with `pip install -U "anthropic[bedrock]<2"`.